**My homemade worker for self-hosted Claude Managed Agents fetches a work item, runs the tools, and exits. Is that the whole job?**

Not yet. A worker built directly on the Environments Work endpoints has to do what the SDK workers do. Compare yours against these duties, which are not the full list:

- Acknowledge each work item.
- Send heartbeats.
- Download the agent's skills.
- Run only those tool calls that the session's permission policy allows.
- Return each result as a `user.tool_result` or `user.custom_tool_result` event.
- Stop the work item at the end.

From your description, confirm in particular that the permission policy gates execution, that results go back as events, and that the item gets stopped before you exit. The worker code in the Python, TypeScript, and Go SDKs serves as a reference for the rest. Self-hosted workers are in beta.